# Interactive PDF forms in Claude

An interactive PDF form is a document that people complete on screen, inside their PDF reader, as opposed to a static document that only displays text. Claude can design and build such forms from a description in chat. The elements it can include are text fields, drop-downs, checkboxes, clickable links and layouts that run across several pages.

The work is divided between the person and Claude. Claude takes care of the technical details of building the form, and the person decides what information has to be collected. A request should tell Claude four things:

1. The kind of form that is needed.
2. The information it should gather.
3. The people who will fill it out.
4. Any particular fields or sections it has to contain.

Event registration is one use among several. Claude can also design client intake forms, feedback surveys and application forms, each tailored to the requirements that the person states. A consultant who wants an intake form, for instance, would say that new clients will complete it and would list the sections and fields that it needs.

The finished file can be opened in any PDF reader. A recipient clicks into a field to type, picks an entry from a dropdown, or checks a box. Those responses are saved with the PDF when the recipient completes it, and the recipient can then send the file back to whoever distributed it.